Consensus is a Claude marketplace connector for peer-reviewed scientific literature, and it lets users review details of the papers that it finds. According to its listing, these details include authors, journal, year, citation count, abstract, and DOI. The listing adds the qualifier "when available," so a detail such as the DOI is not promised for every paper.